On the Batch API, Claude's asynchronous service at 50 percent off, Claude Fable 5.1 and Fable 5 cost $5 per million input tokens and $25 per million output tokens. Claude Mythos 5.1 and Mythos 5, both limited-availability models for verified organizations, match that rate. Claude Opus 5, 4.8, 4.7, 4.6 and 4.5 all cost $2.50 input and $12.50 output. Claude Sonnet 4.6 costs $1.50 input and $7.50 output.